**A new hire using our Claude apps gateway gets this error. What does it mean?**

```text
API Error: 400 you aren't in a group that can use this gateway. Ask your administrator to add you to one
```

Every upstream in your `gateway.yaml` has a `groups` list, which limits it to members of named identity provider (IdP) groups, and the new hire is in none of them. With no upstream available, the gateway returns this error without contacting any provider. An administrator has two fixes: add the developer to one of the listed groups in the IdP, or add an upstream with no `groups` list. That second kind serves everyone, so list it last. Upstream `groups` lists need Claude Code v2.1.314 or later on every replica.